"If it's self-hosted, all the data statuses flip to eligible," reads a draft FAQ for an open-source kit that builds chess-analysis agents. The agents chat about a game while a slow engine search finishes, and the maintainer wants to check the sentence before merging it.

The kit uses async tools in Claude Managed Agents, a beta feature in which the agent keeps responding while tool calls run. The draft overstates the exception. Async tools are not eligible for zero data retention (ZDR), except in one case: self-hosted Managed Agents under Legacy ZDR. Both parts of that condition belong in the FAQ.

The exception concerns ZDR alone. HIPAA is "Not eligible" for all Managed Agents sub-features, with no exception listed. A corrected entry reads: "ZDR: not eligible, except for self-hosted Managed Agents under Legacy ZDR. HIPAA: not eligible."